**I assume the jurisdiction step in `/legal-clinic:draft` is only about getting the caption right?**

No, the caption is one of three things it handles. In Anthropic's claude-for-legal repository, the jurisdiction step of the `/legal-clinic:draft` skill also covers service requirements, meaning who gets served, how, and by when under the court's rules. It covers local quirks as well, such as page limits, font requirements and standing orders. The skill's instruction to Claude for these is to apply whatever rules the clinic has ingested and to flag whatever wasn't ingested. A court's page limit that the clinic loaded would be applied to the draft, while one that was never loaded would be flagged.